The Claude API, Claude Platform on AWS, and Claude Models on Google Cloud (Anthropic managed) each offer thinking, the feature that lets Claude reason before it answers, through two APIs. The Messages API supports it for all models, and Managed Agents does as well. Usage differs between the two: Messages API requests can carry a `thinking` field, while Managed Agents keeps thinking always on and configures it without such a field.